Because clients put their brand information into its systems, one go-to-market AI company treated security and responsible AI as the first considerations in choosing AI technology. That account comes from its co-founder, who also said in Anthropic's case study that Claude's features had consistently surpassed what the company expected. The co-founder was Chris Lu of Copy.ai, which was using the Claude 3 model family at the time.